To avoid missing a cancel-by window, a contracts team needs to see which agreements renew soon, such as in the next 90 days; in the commercial-legal plugin of Anthropic's claude-for-legal repository, that is the job of `/commercial-legal:renewal-tracker`. A separate need arises when a contract has been amended several times and someone wants to know how one clause, indemnity for instance, changed along the way. For that, the same plugin provides `/commercial-legal:amendment-history`.